Almost none of a daily opportunity feed is relevant to a given business, so postings are screened before the owner sees them, with the cheapest checks run first. Eligibility category (entity type and set-aside status) leads and removes most of the list. NAICS or program area follows, then geography, meaning place of performance or service area. Fourth is dollar size, with both a floor and a ceiling set by realistic capacity. Deadline feasibility is fifth and incumbent presence is last. This six-step filter belongs to the grant-rfp-writer skill in Anthropic's Small Business plugin.